A response union in the Anthropic Go SDK is a single flattened struct that stands for a value with several possible object variants. It contains every field that any of those variants can have. In an illustrative `AnimalUnion` with variants `Dog` and `Cat`, the shared `Owner` field sits next to `DogBreed` and `CatBreed`. To get one specific variant, call its `.AsFooVariant()` method (with `FooVariant` as a placeholder for the variant), or call `.AsAny()` if the union has it and switch on the type.

```go
switch variant := animal.AsAny().(type) {
case Dog:
case Cat:
default:
	panic("unexpected type")
}
```